To show a reader which calls a change adds, removes or only proposes, a plan written with the html-plan plugin (from Anthropic's claude-plugins-community repository) lists them as an indented tree. Every line is one call. Nesting costs 2 spaces per level, and the entrypoint at the top begins at column 2, with or without a mark. The very first character carries the status: `~` changed entrypoint, `+` new call, `-` removed, `?` proposed and drawn dashed, or a space for context. The block that renders this text is `doc-calls`.

```
~ <Composer/>              @ web/src/composer/Composer.tsx:41
-   legacyQueue(message)   @ web/src/composer/queue.ts:30   -- no longer used
```